**`allowedOrganizationUuids` in Claude Desktop on 3P**

`allowedOrganizationUuids`, set under `claudeAiImport` in the managed configuration of Claude Desktop on third-party (3P), lists the claude.ai organizations that users may import history from. With the list in place, users can import only by signing in to claude.ai, and only from an organization on it. A sign-in to any other organization, or to a personal account, is refused. The import wizard's options to import from a file or from earlier sessions on the computer are turned off as well.